**I think the PowerShell script in Claude Code's MDM examples puts the policy into the Windows registry. Is that what it does?**

It writes a file. The template `windows/Set-ClaudeCodePolicy.ps1`, found in `examples/mdm` of the anthropics/claude-code repository, is for use with Intune Platform scripts, and it writes `managed-settings.json` to `C:\Program Files\ClaudeCode\`. The registry route belongs to a different template, the pair `windows/ClaudeCode.admx` and `en-US/ClaudeCode.adml`, which writes `HKLM\SOFTWARE\Policies\ClaudeCode\Settings` through Group Policy or Intune's Import ADMX. Both Windows options are community-maintained examples that may be unsupported or incorrect, so try your chosen one on a single machine before a fleet rollout.